**Reviewing SEPs and draft specification pull requests in MCP**

Review of open Specification Enhancement Proposals (SEPs) and draft specification pull requests is a recognized way to help the Model Context Protocol (MCP) project. A SEP is the proposal that a change to the protocol itself goes through, and SEPs are kept in the `modelcontextprotocol/modelcontextprotocol` specification repository on GitHub. Reviewing sits alongside changing the specification, the docs or the SDKs as a form of contribution. Commenting on a pull request requires no invitation or role.